# Worked Example: Checking a veloVI Result Against scVelo and Four Genes

A researcher has trained a veloVI model, `vae`, for RNA velocity on an AnnData object, `adata`, that has a UMAP and a `cell_type` annotation. She follows the veloVI reference in the scvi-tools skill of Anthropic's bio-research plugin (knowledge-work-plugins repository), with scvelo imported as `scv` and scanpy as `sc`. The plotting code also uses `plt`, which the reference's prerequisite imports don't include.

First she stores the two estimates that the later plots need, drawing 25 samples for each, and builds the veloVI velocity graph.

```python
adata.obs["veloVI_latent_time"] = vae.get_latent_time(n_samples=25)
adata.layers["veloVI_velocity"] = vae.get_velocity(n_samples=25)
scv.tl.velocity_graph(adata, vkey="veloVI_velocity")
```

Next she runs standard scVelo in dynamical mode and places the two streamline plots next to each other. Only the veloVI panel receives a `vkey`.

```python
scv.tl.velocity(adata, mode="dynamical")
scv.tl.velocity_graph(adata)

fig, axes = plt.subplots(1, 2, figsize=(12, 5))
scv.pl.velocity_embedding_stream(
    adata, basis="umap", ax=axes[0], title="scVelo", show=False
)
scv.pl.velocity_embedding_stream(
    adata, basis="umap", vkey="veloVI_velocity",
    ax=axes[1], title="veloVI", show=False
)
```

She then turns to individual genes, using the four from the reference's example. Velocity phase portraits come first. A loop follows that plots each gene's expression against latent time, colored by cell type, to show gene dynamics.

```python
genes = ["SOX2", "PAX6", "DCX", "NEUROD1"]
scv.pl.velocity(adata, var_names=genes, vkey="veloVI_velocity", colorbar=True)

for gene in genes:
    fig, ax = plt.subplots(figsize=(6, 4))
    sc.pl.scatter(
        adata, x="veloVI_latent_time", y=gene,
        color="cell_type", ax=ax, show=False
    )
```